**Q: Is it right that reader feedback, more than the initial prompt, is what made Anthropic's Claude Code marketing briefing useful?**

That is how Adam Ward tells it. The Anthropic field marketer says the weekly marketing briefing his team built with Claude Code became useful when its recipients began sharing feedback and every correction was turned into an explicit rule for Claude. He recommends the same practice to others: use feedback to improve the prompt, writing in each fix as a rule. One example from his project is the hard rule never to invent a URL, added after Claude composed a plausible-looking link for an event that had none listed.